A greeting-card generator has always nudged the randomness of Claude's wording with a slider in its admin panel. After the developer moves the integration to Claude API version `2026-10-21`, every request fails with a 400 error, whichever model is chosen.

The slider feeds a sampling parameter. In version `2026-10-21`, the three sampling fields, `temperature`, `top_p` and `top_k`, are accepted on no model at all. Even Claude Haiku 4.5, which takes a `temperature` from 0 to 1 without thinking under version `2023-06-01`, has no valid value for it here.

The fix is to delete all three keys from the request body. Resetting them to a default-looking number, such as `temperature` 1, still fails. Any shared request builder that adds these fields automatically needs the same cleanup before it sends calls on `2026-10-21`.